A dropdown in a synthetic test-data generator lets QA teams choose any Claude model, and one preset asks for fixture files longer than 128K tokens. The developer needs to know which choices to leave enabled for that preset.

Output up to 300k tokens is a beta capability of the Message Batches API, turned on with the `output-300k-2026-03-24` beta header. Nine models support it:

- Opus: Claude Opus 5.5, Claude Opus 5, Claude Opus 4.8, Claude Opus 4.7, Claude Opus 4.6
- Sonnet: Claude Sonnet 5.5, Claude Sonnet 5, Claude Sonnet 4.6
- Haiku: Claude Haiku 5.5

Claude Opus 5.6, Claude Sonnet 5.6 and Claude Fable 5.2 don't appear in that list, so being newer is no proof of support. The preset should offer the nine models, submit its work as a batch and include the header.